Two kinds of request settings had to be cleaned out of older Sonnet code on June 30, 2026, because each produced a 400 error on the new model. One was a non-default value for a sampling parameter (`temperature`, `top_p`, `top_k`). The other was manual extended thinking, written as `thinking: {type: "enabled", budget_tokens: N}`, which Claude Sonnet 4.6 had deprecated and the new model removed. A third change raised no error: adaptive thinking was active by default. Together these were the migration changes for Claude Sonnet 5.